On her first day with the Claude API, an engineer building a lab-notebook assistant wants to see how large a tiny request is before she sends anything for Claude to answer. She works in Python and already has a persona line and a greeting.

Token counting does this, and the Python SDK exposes it as `client.messages.count_tokens`. She creates a client and passes the model, the system prompt and the messages:

```python
import anthropic

client = anthropic.Anthropic()

response = client.messages.count_tokens(
    model="claude-opus-5-6",
    system="You are a scientist",
    messages=[{"role": "user", "content": "Hello, Claude"}],
)

print(response.json())
```

```json
{ "input_tokens": 14 }
```

The `input_tokens` field is the total for this request on `claude-opus-5-6`. It is an estimate, and the number used when the message is really created might differ slightly. A count belongs to the model it was measured on, so she recounts if she switches models.